**Briefing: how Claude Cowork handles missing sources, unclear notes and email sends**

Anthropic's Claude Cowork product guide makes several statements about what Claude Cowork does when it lacks access, information or permission.

**An inaccessible source is reported.** In the meeting preparation case, Claude Cowork draws on a Gmail thread, Slack exchanges, a shared Google Doc and calendar notes to build a one-page prep doc that links back to the originals. If it could not reach one of those sources, for instance because Gmail isn't connected yet, the guide says it will tell the user.

**Ambiguous notes are flagged.** In the project planning case, messy kickoff notes become a plan with milestones, task breakdowns, owners, a rough timeline and a risks section, delivered as two files: a readable markdown doc and a structured CSV for a tracker. The guide says Claude Cowork will flag the places where the notes were ambiguous rather than invent details. It still recommends asking for that list explicitly, with wording such as "flag anything you had to guess." Its reasoning is that settling five clarifying questions at the outset takes less time than catching invented details afterward.

**Email is not sent without confirmation.** For inbox triage, the guide's example prompt has Claude Cowork place each unread Gmail thread in one of four categories: "needs a response today," "can wait a week," "FYI only," or "escalate to [exec]." The user receives a triage summary and a file of draft replies to review. The guide states that Claude Cowork "will never send email on your behalf without explicit confirmation on each send."